**Q: I'm new to the `ant` CLI for the Claude API. What's the syntax for changing one setting on one of my profiles?**

The pattern is `ant profile set <key> <value> --profile <name>`. The key and the value are separate arguments, and `--profile` says which profile (a named, stored sign-in with its settings) receives the change. This example writes a workspace ID to a profile called `other-ws`:

```bash
ant profile set workspace_id wrkspc_01... --profile other-ws
```

Replace `wrkspc_01...` with your full workspace ID. Afterward, `ant profile get --profile other-ws` lets you inspect the profile. For `workspace_id` in particular, there is one more step: tokens already issued aren't rebound by the edit, so run `ant auth login --profile other-ws` to get a token for the new workspace.